**No match, even though a destination covers all workspaces**

You filter telemetry destinations by one workspace ID through the Claude API and nothing matches, although a destination has `workspaces.type` set to `all`. Check whether the ID really belongs to a workspace in your organization. If it doesn't, no destination matches it, and `all` destinations are included in that rule. This is how `workspace_ids[]` works on List Telemetry Destinations (`GET /v1/organizations/telemetry_destinations`).